Starting work in the browser and continuing it on mobile or desktop requires no re-explaining, because the session is tied to the user's account rather than to one computer. Anthropic built Claude in Chrome this way: each conversation goes into the user's history. Skills carry over too, since one saved from the side panel can be run from any surface.